A hotel-concierge bot runs a pre-flight check: if the hotel's record shows nothing against it, the code assumes Anthropic will accept the request and skips error handling. This morning a request for one hotel was refused even though the check passed.

The check reads `enforcement_status` on the hotel's Claude Platform user profile, the record created per end customer. The value `unrestricted` says only that the profile shows no open enforcement action, meaning no visible restriction or ban. Anthropic can still refuse a request carrying that profile's ID for a reason the enforcement fields don't show. On Claude Platform on AWS, the fields also don't always report actions.

The bot should handle refusals whatever the status says, and log two identifiers when one happens: the request ID and the `uprof_` ID. Include both when asking Anthropic about the refused request.